While checking whether a stdio server is modern or legacy, a Model Context Protocol (MCP) client also states which modern protocol version it would like to use. Modern here means versions based on per-request metadata, as opposed to legacy versions that need an `initialize` handshake. Under the 2026-07-28 specification, the check is a `server/discover` request, and the place where the client sets its preferred modern version is that request's `_meta`.